Which value belongs in the config file? Priya's wedding-planning agent needs to retain venue shortlists and guest counts between meetings with a couple. It is deployed on Claude Models on Google Cloud (Anthropic managed), and her code sets beta headers explicitly.

Memory stores, a beta feature of Claude Managed Agents, provide that cross-session recall. Memory store calls, such as `POST /v1/memory_stores/{memory_store_id}/memories`, need the beta header `agent-memory-2026-07-22` on three platforms: the Claude API, Claude Platform on AWS, and Claude Models on Google Cloud (Anthropic managed). Amazon Bedrock does not use that header; its memory store requests take `managed-agents-2026-04-01`.

Priya sets `agent-memory-2026-07-22` on memory store calls without `managed-agents-2026-04-01`, because sending both returns a 400 error. Session endpoints, including attaching a store to a session, use `managed-agents-2026-04-01`. On her platform, memory stores aren't supported for sessions on self-hosted environments.